**Questions and answers: session files on infrastructure you host**

These answers cover Claude Managed Agents (beta, header `managed-agents-2026-04-01`) when each session gets its own self-hosted sandbox, launched by a spawn script or by an SDK poller.

*Can I ask Anthropic to attach a dataset or a GitHub repository to my sandbox?*

No. Anthropic mounts neither files nor GitHub repositories into self-hosted sandboxes. Staging, meaning copying a session's files into its sandbox, is your job.

*What does staging involve from start to finish?*

It has three parts. You put references to the files in the session's `metadata`. Your spawn script or `--on-work` handler, the code that runs when work is claimed, then retrieves the session and reads that `metadata`. Finally, it places the files in the working directory, finishing before any tool runs.

*At what point do I supply the reference?*

You supply it when you create the session. With the Python SDK, `metadata` is an argument next to the agent and environment IDs:

```python
session = client.beta.sessions.create(
    agent=agent.id,
    environment_id=environment.id,
    metadata={"input_file": "s3://my-bucket/data.csv"},
)
```

*Does that call copy `data.csv` into the sandbox?*

It does not. The call stores the S3 path on the session, and your own script or handler has to fetch the object.

*Do I need Workload Identity Federation to make session requests?*

Federation is one route: a workload trades its identity token for an access token. The Claude API accepts other credentials too, and an API key is one of them.